Debug dumps from a bakery's inventory forecasting tool, written in PHP, look different after an upgrade. Where a Claude tool object used to show the named constant the developer passed in, it now shows the plain underlying value. He wonders whether every call site needs rewriting.

The calls can stay. In v1 of the Claude API PHP SDK, which uses API version `2026-10-21`, `with()` and setters such as `withAllowedCallers()` accept either an enum case or its value, as before:

```php
$tool = CodeExecutionTool20250825::with(allowedCallers: [AllowedCaller::DIRECT]);
```

The difference is in storage. Earlier versions kept the case as passed, and v1 keeps the case's value, matching what the property types already declare. The JSON sent to the API is the same, and objects built from a response don't change. Code that reads the property back must compare against `AllowedCaller::DIRECT->value`, because a comparison with the case is now false and throws nothing.